**Worked example: surveying a sales team about Claude**

Priya is an Admin on a Claude Enterprise plan, where surveys are in beta. Her organization doesn't use customer-managed encryption keys (CMEK), so the feature is open to her. She wants to learn how the sales team uses Claude.

In Analytics > Surveys she clicks "New survey" at the upper right, names the survey, sets start and end dates, selects the Sales group, and has the survey appear in both Cowork and Chat.

Four questions are already filled in:

1. The most valuable thing the user has done with Claude recently, and how they could tell the outcome was better than without Claude (text).
2. What, if anything, Claude changed about the time that work took (multi-select).
3. One way of using Claude that a teammate should copy (text).
4. What would break or slow down first if the team lost access to Claude tomorrow (text).

Questions can be added or removed before the survey goes live. Priya keeps all four. She checks the preview and reads the estimated reach panel, which tells her the size of the selected audience, how many of those users are active in Cowork or chat, and the expected response count. She schedules the survey instead of saving it as a draft.

Results aggregate while the survey is live, so she doesn't wait for the end date. She sees total responses, the response rate, and the Cowork versus chat split. The time question appears as a bar chart, and written answers arrive in a feed tagged by group, surface, and date, which can be filtered by group.